`anthropic.BetaRawContentBlockDeltaEvent` and `anthropic.BetaRawMessageStopEvent` are two cases to handle when switching on `event.AsAny().(type)` for events from the beta streaming tool runner in Claude's Go SDK. The delta event needs a second switch on `Delta.AsAny().(type)`: `anthropic.BetaTextDelta` exposes `.Text`, and `anthropic.BetaInputJSONDelta` exposes `.PartialJSON`. The stop event marks the end of a message, a convenient point to print a newline.

```go
switch eventVariant := event.AsAny().(type) {
case anthropic.BetaRawContentBlockDeltaEvent:
	switch deltaVariant := eventVariant.Delta.AsAny().(type) {
	case anthropic.BetaTextDelta:
		fmt.Print(deltaVariant.Text)
	case anthropic.BetaInputJSONDelta:
		fmt.Print(deltaVariant.PartialJSON)
	}
case anthropic.BetaRawMessageStopEvent:
	fmt.Println()
}
```